**I see `"amount": null` for a member in the effective spend limits output, so that person has unlimited spend, right?**

Not necessarily. In List Effective Spend Limits, the Claude API endpoint at `GET /v1/organizations/spend_limits/effective` for Claude Enterprise organizations, a null `amount` means that no limit applies for that row's `period`, and it says nothing about the other periods.

Daily, weekly and monthly limits each resolve independently. A member whose daily row has `amount` set to `null` may still be capped by a weekly or monthly limit. Before you label anyone uncapped, look at all of that member's rows, and make sure a `period[]` filter on your request isn't hiding the period that holds the cap.